# A conversation about a tidy-up in Google Cloud Storage

Two engineers share a Google Cloud project. One of its buckets serves as customer-owned storage for Enterprise Frontier Safeguards (beta), and workspaces are attached to it, that is, set to use it, through the Admin API.

**Priya:** I standardized default keys across our buckets yesterday, including the safeguards one. Is that a problem?

**Tom:** It is. The setup file sets that bucket's default key, and we aren't supposed to change it. Whenever we attach the bucket to a workspace, Anthropic compares the default key with the one the bucket had when we activated it. Our next attach would come back as a 400.

**Priya:** How do I undo it?

**Tom:** Go to the folder we originally applied the setup file from and apply again with the same values. Check that the plan destroys nothing. Once the key is back, we send the attach request.

**Priya:** Then I can disable the key I switched it to.

**Tom:** Leave it enabled. Anything written under that key is still encrypted with it.

**Priya:** Suppose I still prefer my key. Could I register a fresh bucket and start there?

**Tom:** The order matters. Wanting another key is one of two cases where we contact our Anthropic account team, and the other is being unable to set the original key back. That conversation comes first. Registering a new bucket under a new name, and applying a new setup file from a new empty folder, both wait until after it.